The backend's allowed origins must include `http://localhost:<frontend_port>`, the local address of the frontend with its port filled in, and confirming this is one of three checks for a cross-origin failure. The other two are looking at the CORS middleware on the backend and looking at preflight OPTIONS handling. An autonomous coding agent is told to run these when it meets a "CORS blocked" error, according to `prompts/DEBUGGING_GUIDE.md` in anthropics/riv2025-long-horizon-coding-agent-demo, the archived repository from the AWS re:Invent 2025 demo.